**Why does `last_results` look out of date while Claude's `wait` call is pending? My skip check for progress updates reads it.**

It reflects an earlier state. In Anthropic's sample Python loop for async tools on the Claude Messages API, `last_results` holds the results in the last message while no response from Claude follows it:

```python
last_results: dict[str, ToolResultBlockParam] = {}  # by tool_use id
```

The loop stores a response only once each of its calls has a result. During a hold, when the `wait` call is left unanswered until a running call finishes or the time limit passes, the response isn't stored yet. So `last_results` still has the results from before that response. Decide whether to skip an update only after `add_response`, the step that stores the response.